**Tracing a model reply back to its session and people**

Administrators of self-hosted Claude Managed Agents can work out which session produced a given model reply and who was behind it, including for a session that has since been deleted. The lookup relies on IDs, plus identifiers for people under single sign-on, and those identifiers may be email addresses. Nothing from the conversation itself is stored for this purpose. What makes the lookup possible is the server's record of each model reply, kept for 45 days by default.